A monorepo maintainer tuned Claude Code for her team: how separate working copies are created, where pull request links point, and how much detail the transcript shows. A teammate who prefers the desktop app says none of it seems to take hold.

In a local session of Claude Desktop's Code tab, these keys work differently:

* `worktree.baseRef`, `worktree.sparsePaths` and `worktree.symlinkDirectories` aren't used for the worktree, the separate working copy, that the Code tab creates for a session.
* `prUrlTemplate` isn't applied; pull request links use the pull request's own URL.
* `verbose` and `viewMode` don't set the view; each user chooses it under **Transcript view** in the session menu.

The teammate can adjust the transcript from that menu himself. The maintainer can leave every key set, since they all still apply in the terminal.